The component path fields `commands`, `agents`, `hooks` and `mcpServers` tell Claude Code where to find parts of a plugin. The complete sample `plugin.json` in the plugin-structure skill's manifest reference (plugin-dev plugin, anthropics/claude-plugins-official) sets all four. There, `commands` is an array of two directories, `agents` is a single string, and `hooks` and `mcpServers` each point to a JSON file. Every value is a relative path that begins with `./`.

```json
{
  "commands": ["./commands", "./admin-commands"],
  "agents": "./specialized-agents",
  "hooks": "./config/hooks.json",
  "mcpServers": "./.mcp.json"
}
```